**Finding the expensive turn and spotting rate limits**

A data team led by Chloe runs overnight batch agents. She wants to know which turns of a long conversation account for the most usage, and she wants her job to recognize rate-limit notices without picking through loosely structured messages. Two additions in version 0.1.49 of the Claude Agent SDK for Python apply.

The release added `RateLimitEvent`, a typed message for rate-limit events, and it preserved per-turn `usage` on `AssistantMessage`, the message type for Claude's replies. In her message-handling code, Chloe branches on the type:

```python
if isinstance(message, RateLimitEvent):
    print("rate limit event", message)
elif isinstance(message, AssistantMessage):
    print("turn usage", message.usage)
```

Logging `usage` for each `AssistantMessage` gives her a turn-by-turn record. Her batch environment has to run version 0.1.49 or later for both the typed event and the preserved field.